As announced on July 16, 2026, the 1Password integration for Claude is in beta in Claude Desktop on macOS, with Claude in Chrome. Four plans are covered: Pro, Max, Team and Enterprise. The integration lets Claude use logins stored in 1Password to finish browser tasks that need a sign-in.